**New to this. For container-per-session Claude Managed Agents with memory stores, which piece runs on the host and which goes in the image?**

The poller stays on the host: `ant beta:worker poll --on-work` or the SDK poller. The image is built around the SDK worker rather than `ant beta:worker run`, because the `ant` CLI worker doesn't mount memory stores. Its entrypoint constructs `EnvironmentWorker` and services the one claimed item, as in this Python line:

```python
await EnvironmentWorker(client, workdir="/workspace").handle_item()
```

With no arguments, `handle_item()` reads `ANTHROPIC_SESSION_ID`, `ANTHROPIC_WORK_ID` and `ANTHROPIC_ENVIRONMENT_ID`, and takes the per-session secret from `ANTHROPIC_WORK_SECRET`. You can pass the secret explicitly as `work_secret=` (Python), `workSecret` (TypeScript) or `WorkSecret` (Go). Keep `ANTHROPIC_ENVIRONMENT_KEY` out of the container; running on the secret alone needs Python SDK 1.5.0, TypeScript SDK 0.125.0 or Go SDK 1.72.0 or later.